**The five `inference.provider` values**

In self-hosted Claude Managed Agents, `inference.provider` identifies what answers your server's model calls. It takes one of five values: `anthropic` for the Claude API, `bedrock`, `vertex`, `foundry`, or `gateway` for your own model gateway, which carries an extra `format` setting. Several features depend on this choice, and availability can also shift with the model and the region. Review support, including your provider's own documentation, before picking or changing a value, since an unsupported feature doesn't always produce an error.